**I'm new to this. What should I put in my prompt when I ask Claude for an investment memo?**

Tell Claude three things: the company you're evaluating, the metrics that drive your investment decision, and the deliverable format you need. An example prompt from Claude Academy names the company and ticker, then has three parts:

- **Data pulls, each with its platform:** Daloopa for 12 quarters of revenue, operating margins and free cash flow; Kensho for competitors listed in SEC filings.
- **Analyses:** segment growth versus company growth, free cash flow conversion, year-over-year margins, competitor benchmarks, customer concentration risk.
- **Word memo sections:** executive summary with recommendation, business overview, financial performance, competitive positioning, valuation, key risks.

The workflow uses capabilities available to Claude Enterprise customers, and the data connectors may need provider subscriptions or licenses.